If Claude apps gateway refuses a developer's Claude Code session after the team has been pinned to its own model ids, check how the session was launched. A session started with no model choice uses the default model, which isn't in the `availableModels` allowlist that the gateway enforces for a pinned team. The developer needs to name the team's id at startup with the `--model` flag, for example `--model platform-claude-opus-4-8` for the platform team.